# Walkthrough: the top of `src/main.rs` in a Rust MCP client

After `cargo new mcp-client-rust` and `cd mcp-client-rust`, the Rust client from the Model Context Protocol (MCP) "Build an MCP client" tutorial (docs version 2026-07-28) lives in `src/main.rs`, in a package set to `edition = "2024"`. The file opens with imports and constants.

The MCP imports come from `rmcp`, the Rust MCP SDK kept in the modelcontextprotocol/rust-sdk repository:

```rust
use rmcp::model::{
    CallToolRequestParams, CallToolResult, ClientCapabilities, ClientConfig, Implementation,
    ProtocolVersion, Tool as McpTool,
};
use rmcp::service::{ClientLifecycleMode, ClientServiceExt, RoleClient, RunningService};
use rmcp::transport::TokioChildProcess;
```

Three modules are involved. `rmcp::model` supplies seven names, and `Tool` is renamed `McpTool` on import. `rmcp::service` supplies four. `rmcp::transport` supplies `TokioChildProcess`, and the client reaches its server over the crate's child-process stdio transport.

Among the constants are those that describe the model and the Anthropic Messages API:

```rust
const MODEL_ANTHROPIC: &str = "claude-haiku-5-5";
const MAX_TOKENS: u32 = 10000;

const ANTHROPIC_API_BASE: &str = "https://api.anthropic.com";
const ANTHROPIC_VERSION: &str = "2023-06-01";
const REQUEST_TIMEOUT: Duration = Duration::from_secs(120);
```

Reading them in order: the model is `claude-haiku-5-5`, which may think before it answers. Its `max_tokens` value of 10000 covers thinking plus the reply, so anyone changing it must leave room for both. Requests go to `https://api.anthropic.com` with API version `2023-06-01`. Every individual Messages API request gets a timeout of 120 seconds.